**Q: My understanding is that after the setup chat, the Small Business plugin lets me look at my business profile before anything gets saved. Is that how it's designed?**

That is correct. In Anthropic's Small Business plugin, the smb-onboard skill tells Claude to show the draft business profile, wait for the owner's approval, and only then write it. The skill's gotchas file treats "Got it, I've saved your business profile!" with no preview as the bad example. Its reasoning is that silent writes feel intrusive and remove the owner's chance to correct misheard answers. A preview also confirms that Claude understood correctly, and it often surfaces a correction the owner would not have volunteered. The good example ends with "Look right? I'll save it once you confirm."